A freelance iPhone developer is building an app for a museum's online lecture series, delivered as Zoom webinars. Viewers should be able to submit questions from their phones, and the curator presenting should see the full list.

On iOS, the Zoom plugin's Meeting SDK webinars reference (in Anthropic's knowledge-work-plugins repository) handles this with a Q&A controller obtained from `meetingService.getWebinarQAController()`. A viewer submits a question with `askQuestion(_, isAnonymous:)`, and the example passes `false` for `isAnonymous`. Listing every question with `getAllQuestionList()` is marked as a host or panelist action, so it belongs on the curator's screen.

```swift
let qaController = meetingService.getWebinarQAController()

// Ask question
qaController?.askQuestion("What is the pricing?", isAnonymous: false)

// Get questions (host/panelist)
let questions = qaController?.getAllQuestionList()
```